Every session in a Kubernetes install of Claude Managed Agents self-hosted sandboxes has a volume mounted at `/workspace`. With no storage choice in the settings file, that volume lands on whichever class `kubectl get storageclass` shows as `(default)`. If the workspace volumes belong on a different StorageClass, name it in the `cma-sandboxes` chart setting `sandbox.workspace.storageClassName`.